**Federation or static credentials for MCP tunnel setup?**

It depends on whether you have an OIDC identity provider. MCP tunnels on Claude Platform (research preview) connect a workspace to private Model Context Protocol (MCP) servers, and the stack you deploy has to authenticate to the Tunnels API. With an OIDC provider such as a Kubernetes cluster, cloud IAM, or SPIFFE, pick programmatic access through Workload Identity Federation, the recommended option, in which the stack mints short-lived API tokens from your provider. Manual credentials suit teams without such a provider, and anyone who is testing. In that mode you supply the tunnel token from the Claude Console and a server certificate signed by a CA you register there.